**Sale & Profit Check for Etsy is just one discount calculator skill, right?**

No, the plugin bundles more than that. Sale & Profit Check for Etsy, listed in the Claude marketplace, includes a connector named Makebox, which connects to `mcp.makebox.ai`, along with five separate skills:

- `check-sale-profit`, for what a sale or discount does to profit
- `choose-sale-dates`, for good upcoming moments to run a sale
- `find-discount-limit`, for the biggest discount that keeps a chosen profit or margin
- `price-change-check`, for the effect of raising or lowering a price
- `profit-by-listing`, for profit and margin per listing at current prices

So the package is one connector plus five skills, each aimed at a different pricing question from an Etsy seller.